Amara notices her personal plugin preferences listed among the files that git is about to commit. Those preferences live in a `.claude/plugin-name.local.md` file, the per-project settings file that Claude Code plugins can read from hooks, commands and agents. The plugin-settings skill in the plugin-dev toolkit treats such files as user-managed and not meant for git, and it says to always add two patterns to `.gitignore`:

```gitignore
.claude/*.local.md
.claude/*.local.json
```

The first line covers markdown settings files in `.claude/`, and the second covers files there that end in `.local.json`. The skill gives plugin authors one more job: document these `.gitignore` entries in the plugin's README, where someone like Amara would find them during setup.